**What renews itself and what does not in SPIRE federation with the Claude API**

Three things change over time when a SPIRE workload uses Workload Identity Federation: the JWT-SVID (the workload's signed identity token), the Anthropic access token, and the trust domain's signing keys. Each has a different owner.

| Item | Renewed by |
|---|---|
| JWT-SVID | spiffe-helper or a token provider |
| Anthropic access token | The Anthropic SDK |
| Inline signing keys | The operator |

**JWT-SVID.** With the spiffe-helper sidecar, the SDK rereads the file named in `ANTHROPIC_IDENTITY_TOKEN_FILE` for each token exchange and so picks up the latest rotated token. With a token provider, which every SDK language except Java accepts, the SDK calls the provider before each exchange to get a fresh, unexpired token from the SPIRE Agent socket. Python's py-spiffe and Go's go-spiffe are mature clients for that call.

**Access token.** Its lifetime comes from `token_lifetime_seconds` in the federation rule, a field that does not describe the JWT-SVID. The SDK refreshes the access token automatically before expiry.

**Signing keys.** SPIRE rotates them by default on the CA schedule (`ca_ttl`, 24 hours). A federation issuer registered with `"jwks": {"type": "discovery"}` and the OIDC Discovery Provider's public URL lets Anthropic retrieve the keys: it fetches `/.well-known/openid-configuration` and follows `jwks_uri`. An issuer with an inline JSON Web Key Set needs an update at every rotation. The new key must be added before workloads present it, and superseded keys must be removed after their tokens have expired, because leftover inline keys stay trusted indefinitely.